**What `canUseTool` receives in the AskUserQuestion HTML previews demo**

`canUseTool` is the TypeScript Claude Agent SDK callback that the AskUserQuestion HTML previews demo uses to intercept the `AskUserQuestion` tool. It fires when Claude calls that tool and is given the questions. Because the demo enables HTML previews, an option's HTML fragment is available at `questions[].options[].preview`. The setting passed with the `query()` options is:

```ts
toolConfig: { askUserQuestion: { previewFormat: "html" } }
```

Without this setting, options carry only `label` and `description`. An option may also have no preview, as with yes/no questions or plain text picks.